**One reporting tool for a Console org and an Enterprise org** *My company has both a Claude Console organization and a Claude Enterprise one. Which parts of `client.beta.organization.analytics` can my tool run against both?*

The portable parts are `.analytics.usage` and `.analytics.cost`. They make up the Usage and Cost Analytics API, which serves Console and Claude Enterprise organizations alike.

The `.analytics` accessor in Anthropic's SDKs also hosts a second, distinct API: the Claude Enterprise Analytics API. That one is for Claude Enterprise organizations, which call it with a scoped key that the primary owner creates in claude.ai, not with an `sk-ant-admin` key. The shared name doesn't make them one product, so run the Enterprise Analytics calls only against your Enterprise organization.